**Counting tokens for structured-output requests in the `anthropic` Python SDK 1.x**

Structured output asks Claude to answer in a given format, which Python code can describe in two ways. One is a raw dict such as `{"type": "json_schema", "schema": ...}`. The other is a type, such as a Pydantic model class. SDK 1.x routes the two through different parameters, and the two `count_tokens()` methods do not match each other.

The non-beta `messages.count_tokens()` keeps `output_format`, but for types only. In 0.x it took a dict as well. In 1.x a dict raises `TypeError`, as it does on `messages.stream()` and `beta.messages.stream()`.

`beta.messages.count_tokens()` has a different history. The dict was the only form it ever took, so 1.x leaves it with no `output_format` parameter at all. `beta.messages.create()` and batch params lost the parameter too.

Every dict moves to the `format` key of `output_config`. With `Order` as a Pydantic model, the valid calls are:

```python
# Non-beta counting with a type: unchanged from 0.x
client.messages.count_tokens(..., output_format=Order)

# Beta counting: output_config
client.beta.messages.count_tokens(
    ...,
    output_config={"format": {"type": "json_schema", "schema": Order.model_json_schema()}},
)
```

If a call already passes `output_config`, for instance to set `effort`, the `format` key joins that existing dict.

The same test sorts calls elsewhere in the SDK. The `parse()`, `stream()` and `tool_runner()` helpers still take `output_format=Order`, and a type is the single form they accept. Look at the value: a class name is left alone, and a dict literal is migrated.